Ingrid, a test engineer, built a fake HTTP server for her team's Go integration tests. She registered its edit routes under PUT and PATCH, and none of them ever receive a request.

Her code uses the beta Claude Tag bundle resources of the Anthropic Go SDK, where every sub-resource `Update` method sends POST, on the same path that the matching `Get` reads. Four resources under `client.Beta.Organization.ClaudeTag.Bundles` have an `Update` method:

| Resource | Path for `Get` (GET) and `Update` (POST) |
|---|---|
| `Plugins` | `/v1/organizations/claude_tag/bundles/{bundle_id}/plugins` |
| `Repositories` | `/v1/organizations/claude_tag/bundles/{bundle_id}/repositories` |
| `Credentials` | `/v1/organizations/claude_tag/bundles/{bundle_id}/credentials/{credential_id}` |
| `Domains` | `/v1/organizations/claude_tag/bundles/{bundle_id}/domains/{domain_id}` |

Ingrid changes the fake server so that each of these four paths answers both GET and POST, telling reads from edits by the HTTP method. The fifth sub-resource, `Targets`, has no `Update` method and needs no edit route.